**I figured Amazon Bedrock has interleaved thinking for all the same models as the Claude API. True?**

Its list is shorter. On Amazon Bedrock, interleaved thinking (reasoning between tool calls) is available through the Messages API for these models:

* Claude Fable 5.1 and 5
* Claude Mythos 5.1 and 5
* Claude Opus 5.5, 5, 4.8 and 4.7
* Claude Sonnet 5.5 and 5
* Claude Haiku 5.5

Claude Haiku 4.5 is the only beta model there, and it interleaves only with the deprecated extended thinking and the header `interleaved-thinking-2025-05-14`. Claude Opus 4.5, in beta on the Claude API, isn't listed. Amazon Bedrock (bedrock-runtime) is a separate platform entry with a different set of models.